**The founder loses her phone abroad**

The founder of a coffee-subscription company messages from an airport that her phone is gone. The operations developer runs the usual lost-device script against her account and gets an error, then asks another owner to try from the web interface.

Both routes are closed, because she is the primary owner of the company's Claude Enterprise organization. The Admin API's beta request `POST /v1/organizations/users/{user_id}/sign_out` can't sign out the primary owner and returns 400 with the error code `cannot_sign_out_primary_owner`. Nobody in the organization can do it for her, and the Members page doesn't allow it either.

She has to sign out her own sessions from her account settings in claude.ai. The script can recognize that error code and print this instruction in place of a generic failure. For every other member, a key with the `write:members` scope does the job.